**Q: When Claude Cowork builds a project plan from rough notes, I always ask it to list whatever it had to guess. Is that a good practice or overkill?**

It is the practice that Anthropic's Claude Cowork product guide recommends. For project plans built from kickoff notes, the guide says to ask explicitly for the ambiguity list, meaning the places where the notes were unclear, and it suggests this wording:

```
flag anything you had to guess
```

The guide's reasoning is about time: resolving five clarifying questions up front is faster than catching invented details later. It also says that Claude Cowork will flag ambiguous spots in kickoff notes rather than inventing details, but it still recommends making the request explicit.